**The name belongs to something older**

A wedding-planning company's developer resent a failed request to publish a seating-chart plugin and learned that the name was taken. The existing plugin turned out to be a coworker's from the spring. He is tempted to push his files onto it and move on.

The Plugins API on Claude Platform lets you treat an existing plugin as the result of your failed Create a plugin attempt only under narrow conditions. Three outcomes of a `409 plugin_name_taken` response rule it out:

* The response has no `details.plugin_id`.
* The plugin that it names is not yours, judged by whether `created_by` is an `api_actor` with your key's `api_key_id`.
* Its `created_at` is earlier than your first attempt, after allowing for clock difference.

In each case, do not go on with that plugin. Follow the general guidance for the `plugin_name_taken` error.